On inheriting a Terraform folder at a campsite-reservation company, an engineer writes a warning card for messages that shouldn't be waved through. The folder built the Google Cloud Storage bucket for customer-owned storage, a feature of Enterprise Frontier Safeguards (beta) on Claude Platform.

The first entry covers "Instance cannot be destroyed." and "organization_id differs from the value that Terraform's state keeps". Either one calls for the values from the first apply. If that first `organization_id` was wrong, change nothing and contact the Anthropic account team.

The second entry covers a plan saying a grant "is tainted, so must be replaced." Don't apply that plan. Check whether the grant is in Google Cloud. If it is, run `terraform untaint` with the grant's address. If it isn't, run `terraform state rm` with the address and apply again.

A footnote adds: never run `terraform taint` on a grant.